**Same `stop_reason`, `max_tokens`, but one Claude run should error and another should return text. What decides it?**

The turn's content decides. With the beta tool runner in the TypeScript SDK (`client.beta.messages.toolRunner`), a `max_tokens` stop on a turn containing a `tool_use` block means the tool input was cut off. Raise that as an error and don't retry it; the input may still pass Zod validation, and `@anthropic-ai/sdk` releases before 0.121.0 run the tool anyway. On a plain text answer, `max_tokens` simply ends the loop, and the runner returns the truncated text as the final message.

```typescript
class TruncatedToolInput extends Error {}

const hasToolUse = message.content.some((b) => b.type === "tool_use");
if (hasToolUse && message.stop_reason === "max_tokens") {
  throw new TruncatedToolInput(`tool input cut off by ${message.stop_reason}`);
}
```

Here `message` comes from `await messageStream.finalMessage()`. Have your `catch` block rethrow `TruncatedToolInput` so that it skips the retry.